**My client never sees the agent's call that starts a workflow, so where would I get the run's ID from?**

From the `workflow_run.created` event. With dynamic workflows in Claude Managed Agents (beta), you don't see the workflow itself or the calls that the agent makes to start and manage runs. You follow a run through its events on the primary thread's stream, and `workflow_run.created` is the one that introduces it.

That event carries four things worth storing: the `workflow_run_id`, which begins with `wrun_`, the run's `name`, its `description`, and `phases`, the list of phases that the workflow declares. Use the `workflow_run_id` as your key, because the run's later events refer to it. A status event comes after `created`, so take the run's state from that event.